Teaching feedback staff to prompt Claude and, equally, to sanity check its answers was the heart of one humanitarian rollout, which grew only as test results built confidence. Those staff are the people who handle community feedback in a given country, called focal points. For that reason Nayid Orozco of Prosper Global said that bringing Claude into CARM, its Community Accountability Reporting Mechanism, was "less about the technology and more about people."